An empty dashboard shortly after turning on GitHub analytics for Claude Code can simply be a matter of timing. Data is currently processed once a day, and the first figures may need as long as 24 hours to show. The numbers start filling in on their own after setup. This schedule applies to Claude Code contribution metrics, a public beta feature for Team and Enterprise organizations.